**Not stored, not passed to Claude, with one caveat**

Denying an upload through Inference hooks has two effects: Anthropic doesn't store the file, and that copy doesn't go to Claude. The denial might leave one path open, since an app can read text itself and send it along with the message. To permit the file, a Claude Enterprise organization's AI security server answers `allow` in the same verdict body that it uses for prompts. The request that prompts this decision arrives when file checks are on and is called a file frame.